A freelance developer has been asked by a language school to pull email statistics into an internal dashboard and to look over the code that receives event notifications from Brevo. Before writing anything, he wants to decide what access to request and how to test the handler.

Brevo Skills – Automations.app, a plugin in the Claude marketplace, includes a skill for both tasks: `brevo-api-and-webhook-planning`. A webhook is a message that one service sends automatically to another when an event occurs. The listing says the skill plans Brevo reporting access or reviews webhook data handling, and it names three things the work relies on: approved account scopes, minimal fields and synthetic fixtures, meaning made-up test data. For the developer, the dashboard falls under reporting access and the handler under webhook review. The plugin's marketplace page has an "Add to Claude" button for installing it.